The Zoom Phone Audio Library API assigns a separate granular OAuth scope to getting, listing, updating and deleting audio items, according to the scopes reference in the Zoom plugin for Claude (anthropics/knowledge-work-plugins repository).

```
Get an audio item      phone:read:audio
List audio items       phone:read:list_audios
Update an audio item   phone:update:audio
Delete an audio item   phone:delete:audio
```

Every one of these four scopes is also listed with an `:admin` suffix and with a `:master` suffix, for example `phone:update:audio:admin` and `phone:update:audio:master`.